**Every Inference hooks request I've logged has a user as the actor. Safe to hard-code that shape in my parser?**

Don't hard-code it. In the frames Anthropic sends to your AI security server for Claude Enterprise Inference hooks, `actor` is a union discriminated on `type`, meaning the `type` value tells you which shape the object has. Today `"user"` is the only kind sent, which explains your logs.

Your server still has to tolerate new `actor.type` values. For a future kind, the only promise is that `type` is present. Branch on `type` first, and read the user fields only when it equals `"user"`.

Labels work the same way: ignore one with an unrecognized `type`, because nothing besides `type` is certain to be on it.